A platform engineer at a game studio has to give the dialogue-writing tool's team access to Claude. The studio's permissions script only lists roles for Vertex AI, and the tool calls `claude.googleapis.com`.

That host belongs to Claude Models on Google Cloud (Anthropic managed), the Anthropic-operated Claude API reached through a Google Cloud project. Access there is controlled by Google Cloud IAM, Google's identity and access management system, through three roles:

```
roles/claude.admin
roles/claude.user
roles/claude.viewer
```

Claude on Vertex AI, the Google-operated offering, uses Google's own roles for Vertex AI instead. The engineer's script needs the `roles/claude.*` names for this tool. The roles also work as a clue in an unfamiliar project: `roles/claude.admin`, `roles/claude.user` or `roles/claude.viewer` points to the Anthropic-managed platform, and Google's Vertex AI roles point to Vertex AI.